Last week's report told a privacy program manager at a hospital vendor that no patient notice was on file in her setup. She hasn't added it yet, and she is surprised to see the same warning this week.

The repeat is intended. The policy-monitor skill in Anthropic's privacy-legal plugin (claude-for-legal repository) tells Claude that when a regime appears in the configured regulatory footprint but no sectoral notice is configured for it, this is a standing gap surfaced on every sweep, not a one-time finding. Each sweep's output should include a coverage block that lists every regime with its notice path and last-updated date, or marks it as missing:

> **Sectoral notice coverage:**
> - [regime]: [configured notice path + last updated, or "NOT CONFIGURED — flag each sweep until resolved"]

Her HIPAA line stays flagged until the gap is resolved.